**One code path for unknown browser members and real failures (Python)**

Unsupported operations need no special branch in a Python client for Claude's browser use tool (`browser_toolset_20260801`). Let the function that maps member names to handlers (`url` for `navigate`, `target` for `left_click`, `text` for `type`) end with `raise ValueError(f"Unknown or unimplemented member: {name}")`. The surrounding `try` then converts it like any other exception. Here that mapping function is called `handle_browser_action`:

```python
try:
    result["content"] = handle_browser_action(block.name, block.input)
except Exception as err:
    result["content"] = f"Error: {err}"
    result["is_error"] = True
    failed = True
```